Calling Claude Opus 5.6 through Amazon Bedrock (bedrock-runtime) takes a prefixed identifier, `global.anthropic.claude-opus-5-6`, and Bedrock is the only platform where the ID differs. Claude Platform on AWS does not share that prefix. It uses the short form, as do the Claude API, Microsoft Foundry and both the Google managed and Anthropic managed versions of Claude Models on Google Cloud. That short form is `claude-opus-5-6`.